A public library's admin screen shows a colored badge while Claude compiles a summer reading list: yellow for in progress, grey for finished. The badge turns grey after the first round of feedback, yet the list keeps changing.

The job runs as an outcome in Claude Managed Agents (beta), where a separate grader scores each iteration against a rubric and reports through a `span.outcome_evaluation_end` event. Only four values of that event's `result` end the outcome:

- `satisfied`: the rubric is met.
- `max_iterations_reached`: grading stops, though the agent may run one final revision before the session goes idle.
- `failed`: the rubric fundamentally doesn't match the task.
- `interrupted`: a `user.interrupt` arrived while the outcome was active.

The fifth value, `needs_revision`, is not terminal. The session keeps running and the agent begins another iteration, so the badge should stay yellow on that result.